Dmitri wants his project's README to show up in an AI client with a friendly label, a file type, a note that it is for people, and a last-edited time. He is unsure which details go at the top level and which are nested.

A `Resource` in the Model Context Protocol (MCP) 2026-07-28 schema describes a known item the server can read, and this one fits his file:

```json
{
  "uri": "file:///project/README.md",
  "name": "README.md",
  "title": "Project Documentation",
  "mimeType": "text/markdown",
  "annotations": {
    "audience": ["user"],
    "priority": 0.8,
    "lastModified": "2025-01-12T15:00:58Z"
  }
}
```

`uri`, `name`, `title` and `mimeType` sit at the top. Inside `annotations`, `audience` names the intended reader, `priority` rates importance where 1 means most important and 0 least important, and `lastModified` is an ISO 8601 timestamp. Only `uri` and `name` are required.